# `couldn't read your organization's settings or policy`

`couldn't read your organization's settings or policy` is a reason Claude Code shows when Code Mode, its experimental feature for making tool calls from JavaScript, didn't start. Begin by starting again. If your Enterprise Admin Console sign-in ended, sign back in and select your organization:

```bash
claude auth login
```

When the reason persists and your network blocks `api.anthropic.com`, ask your administrator to allow that host.